**Import configuration… in Claude Desktop on 3P**

**Import configuration…** is the command in the in-app configuration window of Claude Desktop on third-party (3P) that loads an exported **JSON config** file. It is the required route for such a file, because the app doesn't read an exported JSON config from `configLibrary`, its local configuration directory. The window that holds the command opens from **Developer → Configure Third-Party Inference…**.